`onAuthenticationReturn` is the `IAuthServiceEvent` callback in which the bot joins its meeting in "Transcription Bot (Linux)", a guide in the partner-built Zoom plugin for Claude. The join happens only when the result is `AUTHRET_SUCCESS`. The code builds a `JoinParam` with user type `SDK_UT_WITHOUT_LOGIN`, fills in the meeting number, user name and password, and calls `Join` on the meeting service.

```cpp
void onAuthenticationReturn(AuthResult ret) override {
    if (ret == AUTHRET_SUCCESS) {
        JoinParam join_param;
        join_param.userType = SDK_UT_WITHOUT_LOGIN;

        auto& params = join_param.param.withoutloginuserJoin;
        params.meetingNumber = 1234567890;
        params.userName = "Transcription Bot";
        params.psw = meeting_password;
        // ...
        meeting_service->Join(join_param);
    }
}
```